A curriculum developer is drafting a fifth-grade fractions lesson and has three things that need to stand out: the standard, the exit question, and a private reminder to hold off on settling a student debate. She wonders whether they all get the same kind of box.

They do not. In `lesson.json`, the file that fixes a lesson package's content in the `k12-lesson-plan-creation` skill (GitHub repository anthropics/k12-teacher-skills), a `callout` block's `kind` follows what the content is. `special` holds the one anchoring fact per artifact, the target standard, typically once. `student-task` covers any task students do: the anchor task, the exit ticket prompt, a practice problem shown in the plan. `teacher-note` is an aside the teacher reads but does not say aloud, such as conferring moves or a watch-for.

Her reminder becomes:

```json
{"type": "callout", "kind": "teacher-note", "label": "Debate", "text": "don't resolve yet"}
```